Five steps make up the orientation that a biological researcher receives in Anthropic's bio-research plugin, and Claude is told to take them in order. A welcome message comes first, followed by a check of connected MCP servers and then a survey of the analysis skills. The fourth step brings up optional MCP servers that ship as binary files, and the last asks what help the researcher needs. These instructions are written in the plugin's `start` skill.